**Did Airtree shop around before choosing Claude Cowork? What put it off the alternatives?**

It did. Jackie Vullinghs, a Partner at the venture capital firm Airtree, said the firm had spent a year exploring various AI and automation tools. The complaint was cost relative to coverage: seats and subscriptions quickly add up, especially when a tool is used for only one step in a workflow rather than end to end. Fit mattered too. Vullinghs told Anthropic that Airtree didn't want to retrofit how it works around a new tool, and that Claude Cowork meets the team where it already is, in Google Docs, Granola, and Slack.